# Postmortem: four wrong guesses in our Security posture importer

**Summary.** Our importer reads each control from the Compliance API's Security posture endpoint. It guessed meanings from the names of values instead of using `rating` (the control's result) and the attestation's `state` (whether a person's recorded verdict is in effect).

**Guess 1: `review` is a pending task.** We merged it with the attestation state `review_due`, although the two are unrelated. On an automatic control, `review` means the current value is looser than the recommended value. It is rated `failed` and shown as Failed. Its counterparts `matches_profile` (equal) and `exceeds_baseline` (stricter) both pass.

**Guess 2: Descriptive on the page means `rating` `descriptive`.** The Security posture page uses that label for four statuses:

- `descriptive`: an information-only control that is reported, not rated, and whose attestations are never shown.
- `not_applicable`: the control does not apply to the organization.
- `not_evaluated`: the setting, or one that decides whether the control applies, could not be read.
- `attestation_not_enabled`: nobody can attest, and the API rates it `not_attested`.

**Guess 3: the status list is closed.** We hard-coded the 13 listed values. Six are rated `passed`: `passed`, `matches_profile`, `exceeds_baseline`, `failed_check_accepted_risk`, `attested_completed` and `attested_accepted_risk`. Two are `failed`: `failed` and `review`. Two are `not_attested`: `not_attested` and `attestation_not_enabled`. The first three in the list above are `descriptive`. Because more can be added, an unknown `status` must be counted by its `rating`, and an unknown `rating` as not Passed.

**Guess 4: a `null` state means expired.** It means the same as `in_force` and occurs only on manual controls. Anything else, whether `review_due`, `setting_changed`, `check_passing` or unrecognized, is not in effect.

**Fix (Python).**

```python
is_passed = control["rating"] == "passed"
att = control["attestation"]
shown_in_effect = att is not None and att["state"] in ("in_force", None)
```